# Reference: Sending a Null `speed` on a Claude Fallback Entry

A fallback entry names a model that takes over when a Claude API request is refused. Its `speed` field can be omitted, set to a string, or set to null, and null is a distinct choice that each Anthropic SDK spells in its own way.

| SDK | Null speed |
| --- | --- |
| Python | `{"model": model, "speed": None}` |
| TypeScript | `{ model, speed: null }` |
| Ruby | `{model: model, speed: nil}` |
| PHP | `BetaFallbackParam::with(model: $model)->withSpeed(null)` |
| C# | `new BetaFallbackParam(model) { Speed = null }` |
| Go | `ExtraFields: map[string]any{"speed": nil}` |
| Java | `.speed(Optional.empty())` |
| Rust | `Nullable::Null` |

What null does depends on who performs the fallback.

In client-side fallback, where SDK middleware resends the request, null is the value to put on each entry when the original request uses fast mode (`speed: "fast"`). It removes `speed` from the retry, so the retry is standard speed. Use it there in place of `"standard"`.

In server-side fallback, where the API tries the other models, the beta version decides. With `server-side-fallback-2026-07-01`, a null entry runs at standard speed. With `server-side-fallback-2026-06-01`, the same entry counts as having no `speed` at all, so the attempt can still run fast where fast mode is available and has room. A developer on the `2026-06-01` beta who wants standard speed from a server-side entry should write `"standard"`.